What Claude can do with your data tells you the state of your customer-managed encryption key (CMEK). If Claude reads and writes the data, the key is In use, which it reached from Not attached through a one-way attach. If requests fail because the key was disabled or Anthropic's access was removed, a change that lands within 1 hour, the key is Unavailable until someone re-enables it or restores access. If the key was deleted, whether it was working or unavailable at the time, Anthropic can't recover the data and the state is Deleted.